Control Chrome is an extension listed in the Claude plugin marketplace. Its listing describes it in one line: "Control Google Chrome browser tabs, windows, and navigation". The extension allows Claude to interact with the Google Chrome browser, and it covers four kinds of activity, which are tab management, navigation, page content reading and browser automation.